**Scope of the orchestration-mode result journal**

The result journal in Anthropic's Python orchestration-mode example for the Claude API is a local JSON file of subagent results, keyed by prompt hash. Its deduplication works across runs: a later run reuses what an earlier run recorded. It does not deduplicate within a single fan-out wave, which is one batch of subagents dispatched in parallel. Deleting the journal file clears the recorded results and starts fresh.